**Q: I assumed PagerDuty has `/users/{id}/oncalls` for pulling one person's shifts. Am I just getting the path slightly wrong?**

That endpoint does not exist. The PagerDuty reference in the pagerduty-api skill of Anthropic's claude-tag-plugins repository states that there is no `/users/{id}/oncalls` in the REST API. To find when a user is on call, filter the general on-call list by that user's ID:

```
GET /oncalls?user_ids[]={id}
```

Add `since` and `until` to set the time range you want covered, and add `escalation_policy_ids[]` to narrow the results to particular escalation policies.